**A word in the prompt that changes how hard Claude works**

Neil trains new hires on Claude Code and often types the word `ultrathink` while drafting lessons about it. In VS Code the word began to appear in rainbow colors in the chat box, and he wants it treated as an ordinary word.

`ultrathink` is a keyword. Claude Code 2.1.316 (October 31, 2026) changed it in VS Code to run its turn at `xhigh` effort and to show in a rainbow in the chat box, as in the terminal. That explains what Neil saw: each message containing the keyword ran at `xhigh`.

The same version added the environment variable `CLAUDE_CODE_DISABLE_ULTRATHINK`, which turns the `ultrathink` keyword off. Neil uses that variable on the machine where he writes lessons. On his coding machine he leaves the keyword on and types it when he wants a turn at `xhigh`.